**Worked example: limiting Git pushes with srt request rules**

This configuration for the Anthropic Sandbox Runtime (srt) uses its network request rules, where a read is a `GET` or `HEAD` with no body and a write is anything else.

```json
{
  "network": {
    "allowedDomains": [],
    "deniedDomains": [],
    "tlsTerminate": {},
    "allowRead": ["docs.example.com"],
    "allowWrite": ["git.example.com"],
    "denyWrite": [
      "git.example.com/admin",
      {
        "path": "git.example.com/**/git-receive-pack",
        "unless": ["git.example.com/my-org"],
        "reason": "Push to my-org only"
      }
    ]
  }
}
```

`allowedDomains` is empty, and that is enough, because a host in `allowRead` or `allowWrite` needs no entry there. Masked credentials are the exception and still follow `allowedDomains`. A request to one of these hosts that neither list covers is asked about, whatever `allowedDomains` holds.

`tlsTerminate` is present because srt refuses a host whose requests a rule has to read unless termination was set when the proxy started and the host is not in `excludeDomains`.

A write to `git.example.com/admin/users` matches both `allowWrite` and the first deny entry, since a plain entry covers what is under it. The deny wins: deny beats ask, and ask beats allow. Spelling the path `/ADMIN` or adding a query changes nothing, as paths are compared decoded, in any letter case and without the query.

A push under `/my-org` escapes the second deny through `unless`, which is where exceptions belong. In network rules, unlike file rules, `allowRead` doesn't reopen `denyRead`. Had the `unless` entry been a glob, it would match exactly, as globs in allow lists do. Ask and deny lists are broader, accepting `*` anywhere in a host (`*-upload.example.com`) and letting a path `*` match `/`, because a segment can hold `%2F`.

An SSH or SOCKS tunnel to `git.example.com` hides its requests and is refused, because a deny rule names that host. Where none does, such a tunnel is asked about.